**Cache misses after retuning how much Claude thinks**

Losing cached message history right after a mode switch or a new extended thinking budget is expected on the Claude API. Cached tools and system prompts may be lost along with it. The reason is that thinking parameters are rendered into the prompt itself, so altering them alters what prompt caching has to match. One more request value belongs on the list of suspects, because changing `output_config.effort` can invalidate the cache in the same way.